While testing a wedding seating tool, a developer notices a log in which a guest assignment stops in the middle of a name and nothing comes after it. The app streams from `claude-opus-5-6` on the Claude API, and its tools use strict mode (`strict: true`, which holds inputs to a JSON Schema).

This log shows an unfinished call. A streamed strict call can end after part of it has been received, and its `tool_use` block then stays open. Three signs identify it: no `content_block_stop` event arrives for the block, its input is cut short, and no other block follows it. The stream itself closes in one of three ways: `stop_reason: "schema_enforcement_failed"`, an early stop such as `max_tokens`, or an `error` event. The seating tool should run none of that response's calls and should keep the open block out of its next request.